**`updated_at` is a hint, not a filter**

`updated_at` on a Plugins API plugin object (Claude Enterprise) normally signals new content or a new served version since the last run. An inventory job should not use it to skip plugins, given three gaps. A change limited to `content_scan`, such as a late verdict, leaves it untouched. A waiting version, stored but not yet served, does not necessarily move it, so compare `latest_version_id` with the previous run's value. A plugin removed by Git synchronization or account deletion disappears with no event, visible only as an absence from the full list.